# Design note: what stacks, what falls back, and what is fixed in Claude Tag

Claude Tag is configured per scope: a Slack channel, a workspace, or the whole organization through the **Slack** page. Settings relate to that hierarchy in three different ways.

**Allow rules stack.** An auto mode allow rule pre-approves one action so that Claude's permission checker doesn't stop it. Rules on a workspace or the **Slack** page flow down to every channel beneath, as custom instructions do. A channel's list extends the inherited rules without ever replacing them. Because an allowed action runs with no approval in the moment, an approval meant for one channel goes on that channel's scope, which leaves all other channels unchanged.

**Environments fall back.** A session uses one environment, the first that Claude finds as it works outward from the channel. The last resort is the organization's default environment, which an Owner selects under **Cloud sessions** at `claude.ai/admin-settings/claude-code`. A scope with nothing chosen displays **Organization default** in its picker, yet that text doesn't guarantee the default is in use. An environment chosen in a channel rule (which matches channels by name pattern), on the workspace, or on the **Slack** page comes earlier and may be the one its sessions run on.

**The app's identity is fixed.** The Claude app carries the same name, @-handle, and avatar in every Slack workspace. No scope offers a setting to rename or rebrand it.

When an admin changes a workspace, the effect therefore depends on the setting. A new allow rule reaches all of its channels. A new environment reaches only the channels that nothing earlier in the order covers.